`anthropic.BetaToolUsesKeepParam` and `anthropic.BetaInputTokensClearAtLeastParam` are plain structs in the Anthropic Go SDK, each with a `Value` field. They fill `Keep` and `ClearAtLeast` on `BetaClearToolUses20250919EditParam`, the edit that clears old tool results under the Claude API beta `context-management-2025-06-27`. Neither takes a union wrapper, an `Of...` field or a pointer, which sets them apart from `Trigger`, the union field on the same edit.

```go
Keep:         anthropic.BetaToolUsesKeepParam{Value: 3},
ClearAtLeast: anthropic.BetaInputTokensClearAtLeastParam{Value: 5000},
```